A developer at a small tutoring business has set up an address on her server where Zoom posts notices about events. She realizes that anyone who learns the address could post a fake notice, and she asks how her server can tell real ones apart.

The authentication guide in the REST API skill of the partner-built Zoom plugin, kept in Anthropic's knowledge-work-plugins GitHub repository, says to secure webhooks by verifying the request signature. A webhook is such an incoming HTTP request. The check comes first, and the event is handled only after it passes:

```javascript
app.post('/webhooks/zoom', (req, res) => {
  if (!verifyWebhook(req, process.env.ZOOM_WEBHOOK_SECRET)) {
    return res.status(401).send('Invalid signature');
  }
  
  // Process webhook
  const event = req.body;
  // ...
});
```

Here `verifyWebhook` is the guide's helper that recomputes the signature from the timestamp header, the body and the webhook secret, and compares it with `x-zm-signature`.